**Q: I always assumed Claude starts writing its answer the instant it receives my prompt. Isn't that how it works?**

No, Claude first does extensive work on your input message. Three preprocessing steps come before any response: Claude tokenizes the prompt, creates embeddings for each token, and adds context based on surrounding text. Those three steps operate on the input only. Generating output text is the fourth step, and it begins after the preprocessing is done.

The distinction is useful if you call Claude on Amazon Bedrock and plan to use prompt caching. That feature saves the input preprocessing, so a follow-up request containing the same content can reuse it.